New hires at a retail chain are missing from the company's Claude organization. The identity engineer pressed the resync button yesterday and assumed it had worked.

The Claude Compliance API shows how directory sync actually went. Setup and removal are recorded as `org_directory_sync_add_initiated` when setup is initiated, `org_directory_sync_activated` when sync is activated, and `org_directory_sync_deleted` when it is deleted. Resyncs have three types of their own. `org_directory_resync_started` means a resync was started asynchronously, so it does not show the outcome. `org_directory_resync_completed` means success and `org_directory_resync_failed` means failure.

She looks for failures first, using the `activity_types[]` filter:

```http
GET /v1/compliance/activities?activity_types[]=org_directory_resync_failed
```

Adding `org_directory_sync_deleted` to the array would reveal whether sync was removed altogether.